Citations, the references from Claude's text to passages in documents retrieved by the web fetch tool, come with display guidance on the Claude API. When API outputs are shown directly to end users, include citations to the original source. When outputs are modified before display, including by reprocessing them or combining them with your own material, show citations as appropriate based on consultation with your legal team.